# Decision guide: is an export enough, or do you need a copy?

Claude Desktop on third-party (3P) offers two ways to reach a new device. A user can export data to a zip file and import it, or an administrator can copy the data folders on devices configured through MDM or the Enterprise Admin Console. These questions show where an export falls short.

**Do you rely on live artifacts (interactive pages)?** An export doesn't move them. Ask your administrator to copy your data.

**Is your data near 20 GB or 5,000,000 files?** Beyond either number, an export omits whole groups of files: everything in a project, everything attached to a session, or everything a session produced, largest total first. A complete design or slide deck can be omitted too, and the last screen of the export lists it. A copy suits data of that size.

**Do your projects, tasks, or scheduled tasks in the Claude tab use other folders?** Those folders stay behind in an export. You can copy them yourself and choose them again, or have the administrator copy your data.

**Did you add design systems on the computer?** An export skips them. You can copy their folders and add them again, but changes that Claude made to a design system after you added it aren't in those folders.

**Do you use Code sessions or Code scheduled tasks?** An export moves them, provided you copy and trust their folders before importing. Files attached to Code sessions must be attached again. On Windows, sessions and tasks whose folder is on a mapped network drive don't move, which is a reason to copy instead.